**What can I actually do with RBAC groups through the Claude API?**

The Claude API has a set of beta organization endpoints for RBAC Groups, all rooted at `/v1/organizations/rbac_groups`. They operate on the groups in a Claude Enterprise tenant and cover two areas.

For the groups themselves, you can create a group, list all groups, retrieve one by ID, update its name and delete it. For membership, you can list a group's members, add a User and remove a User, using the `/members` path beneath a group's ID.

Groups provisioned by an identity provider carry source type `"scim"`, and the API restricts changes to them. Groups created through the API have source type `"direct"`.